Anthropic's 2026 Agentic Coding Trends Report makes a forecast about two kinds of organizations. Those that treat agentic coding as a strategic priority in 2026 will, it predicts, define what becomes possible. Those that treat it as an incremental productivity tool will discover that they are "competing in a game with new rules." Agentic coding, in the report's sense, means orchestrating agents that write code.